During a shift change, a warehouse supervisor describes something he used months ago: standing on the loading dock, he would type a request to Claude on his phone, and Claude would carry out the work on his office computer. He can't remember what it was called, and a new colleague wants to try it.

That description matches Dispatch, a limited beta feature tied to Claude Cowork. The phone was where a person sent messages, and the computer was where Claude did the work. Dispatch has since been retired, which means the colleague can't adopt it.

The supervisor should check the support article "What happened to Dispatch in Claude Cowork" (https://support.claude.com/en/articles/13947068) for where to work next. His old Dispatch memory and chats stay unmoved unless he chooses to move them, and the article explains how to keep them.